The contract skill of the Turbooffice plugin for Claude applies to a real estate offer that already exists in TurboOffice. The offer may be from the user's side or from the other party's. The skill covers everything done to that offer afterward, including a change to its terms, whatever the request calls the change. Moving the closing date is one such change.